A television writers' room checks each new scene against a huge series bible for continuity errors. Nearly all of the input is the same bible, reread hundreds of times, so the developer cares most about the price of a repeat read.

That price is the cache-read rate in Claude prompt caching, and it varies by model (MTok means a million tokens):

| Models | Share of base input price | Per MTok |
|---|---:|---:|
| Claude Fable 5.2, Claude Mythos 5.2 | 0.025× | $0.20 |
| Claude Fable 5.1, Claude Mythos 5.1 | 0.025× | $0.25 |
| Claude Opus 5.6, Claude Opus 5.5 | 0.05× | $0.20 |
| Claude Sonnet 5.6, Claude Sonnet 5.5 | 0.05× | $0.10 |

Other models pay about 0.1×. The two columns rank differently. The Fable and Mythos rows have the deepest relative discount, while Claude Sonnet 5.6 and Claude Sonnet 5.5 have the lowest dollar figure in the table.